**Two chances to read an endpoint's secret**

Code that registers a Claude API organization webhook endpoint (beta) should capture one value from the creation response and put it in secure storage, because other responses about the endpoint leave it out. The only other response that carries it is the one returned when the secret is replaced. The value begins with `whsec_`, comes into existence with the endpoint, and lets a handler verify event signatures. Its field name is `signing_secret`.